A consultant is preparing a slide for a retail client who doubts that many people share packaged know-how for AI agents. She needs adoption figures with a date and an attribution.

Anthropic gives two numbers for Agent Skills, the folders of instructions, scripts and resources that agents discover and load on demand. According to Anthropic, as of September 2026, 1 million skills had been published and nearly 280 million installed. The first figure counts skills published, and the second counts installs.

On her slide she should keep the word "nearly" before 280 million, state the September 2026 date, and credit Anthropic. For context she can add that Anthropic published Agent Skills as an open standard in December 2025 and reports that more than 70 agent platforms have integrated it.